Someone who needs OpenTelemetry data for the Claude API or for Managed Agents should first check which product they are monitoring. The setup that exports metrics, events, and optional traces from Claude Code is about Claude Code only. For the Claude API and Managed Agents, Anthropic provides separate guidance, named "OpenTelemetry for the Claude API."